A team that reaches Claude through its Google Cloud project may ask who processes its data and under which retention rules. When Anthropic is the data processor, and the Claude API's data retention policy applies together with its requirements for particular models, the offering is Claude Models on Google Cloud (Anthropic managed). Access through Google Cloud doesn't mean that all data handling happens there, because certain supporting services work on data elsewhere. Anthropic's trust and safety systems are one example.